Billing, authentication and commitment retirement can all be handled through Azure for teams that use Claude by way of an existing Microsoft relationship. The route that makes this possible is Microsoft Foundry, where Claude models are now generally available. The claude.com page for the on-demand webinar "Claude in Microsoft Foundry: Building agents for production" describes this access path.